# Worked example: a research assistant over two sessions

A developer builds a research assistant on Claude Sonnet 4.6 (`claude-sonnet-4-6`) and gives it Claude's memory tool, identified by the tool type `memory_20250818`. The tool enables cross-conversation learning. It works like a notebook: Claude writes down what it learns and refers back to those notes later.

**Session 1.** The user asks the assistant to survey a topic and explains how the findings should be organized. Claude Sonnet 4.6 works through the problem, then writes the pattern that worked into memory, along with its findings and the sources behind them.

**Session 2.** In a new conversation, the user opens a neighboring line of research. An agent with no memory would have lost what it learned, and the user would need to explain the background again. With the memory tool, Claude Sonnet 4.6 applies the recorded pattern immediately and gets to the result faster.

**Later sessions.** The cycle of solving, noting and applying is how an agent gets better at one person's specific tasks over time. For a research assistant built with memory and context management, it supports three abilities:

1. Accumulating knowledge on topics over multiple sessions.
2. Connecting insights across different research threads, such as the two from sessions 1 and 2.
3. Maintaining a bibliography and tracking sources.